**`evaluated_permission` on `agent.custom_tool_use` (Managed Agents, Amazon Bedrock, beta)**

`agent.custom_tool_use` is emitted when the agent calls a custom tool. If the event includes `evaluated_permission`, the client acts on that value the moment the event arrives:

- `allow`: run the tool, then send `user.custom_tool_result`.
- `ask`: send `user.tool_confirmation`.
- `deny`: do not run the tool.

Waiting for `session.status_idle` is a mistake in this case. A session remains `running` while it has other work to do, so an idle event for the call may arrive much later or not at all.